**What should I save after submitting a batch?**

*My setup has two PHP scripts: one submits a Claude Message Batch, and a cron job checks on it later. Which value does the second script need from the first? One of my `customID` strings?*

Save `$batch->id`. In the Claude PHP SDK, `$client->messages->batches->create(requests: [...])` returns a batch object, and its `id` is the argument for both `retrieve()` and `resultsStream()`. Your `customID` strings do a different job: they match individual results to individual requests.

```php
// Script 1
$batch = $client->messages->batches->create(requests: $requests);
$batchId = $batch->id; // store this

// Script 2
if ($client->messages->batches->retrieve($batchId)->processingStatus === 'ended') {
    foreach ($client->messages->batches->resultsStream($batchId) as $entry) {
        echo $entry->customID, "\n";
    }
}
```

The cron job reads results only after `processingStatus` is `'ended'`.